The `state` field of an organization's Compliance Settings in the Claude API reflects whether the Compliance API is enabled. In the response from the beta Update Compliance Settings endpoint (`POST /v1/organizations/compliance_settings`), the field always appears in object form. A value of `{"type": "enabled"}` shows that the Compliance API is on, and `{"type": "disabled"}` shows that it is off.